**Q: Claude Cowork gave me a question with options to click, and none of them match what I want. Do I have to pick the closest one?**

No. If none of the options fit, you can answer in your own words.

These are Claude Cowork's clarifying questions, which Claude asks before starting a task to clear up anything ambiguous about your objectives. Most of them are easy: Claude presents a couple of options, and you click the one that fits. The clickable choices aren't your only way to reply, though. Because Claude uses your answer to close a gap in its understanding before it goes off to do the work, write out what you actually mean when the options miss it.